**Our Anthropic SDK was installed a while ago. Is it fine as is for OpenTelemetry?**

*Polyglot shop with several languages calling Claude. Some services have OpenTelemetry already, and some don't.*

Upgrade first. Step one of setting up OpenTelemetry with the Anthropic SDK is to install it or bring it to the latest version. Setup instructions exist for eight languages: Python, TypeScript, C#, Go, Java, PHP, Ruby and Rust.

What comes next depends on the service. One that doesn't use the OpenTelemetry SDK yet also needs that SDK installed, together with a console exporter, which prints spans so that you can see them before connecting an observability platform. For a service that already uses the OpenTelemetry SDK, the Anthropic SDK upgrade is the only install.